Handling 500 bug fixes independently is something Anthropic engineers have successfully sent AI agents on their team to do, though Anthropic is clear that the work did not begin at that level. Its teams match an agent's autonomy to the reliability the agent has shown and widen it by deliberate choice. Anthropic presents this approach as building trust over time, the fourth lesson in its article "Building effective human-agent teams," dated June 24, 2026.